**`project_write` in the `Projects` tool (TypeScript Agent SDK)**

`project_write` creates or replaces a doc at `path` in the claude.ai Project attached to the session. The doc's text comes from exactly one of two fields: `content`, which carries inline text, or `local_path`, which names a file inside the working directory. Adding `present_to_user: true` marks the written doc as the deliverable the user needs to see.

```json
{
  "method": "project_write",
  "path": "summary.md",
  "content": "Q3 summary draft",
  "present_to_user": true
}
```